# "It was announced, so why can't I use it?" Four kinds of gate on Claude Platform

A release date does not mean that every account got a feature at once. Four releases from December 8 to 10, 2026 each had a different condition.

**An access request.** Workload authorization grants, part of agent identity, launched in beta on December 8, 2026 for Claude Managed Agents on the Claude API. They let an agent call an OAuth-protected MCP server as itself, with no secret for you to store. You had to ask for them at https://claude.com/form/workload-authorization-grants.

**A gradual rollout.** The same day, Compliance API keys restricted to one organization started returning more of the Activity Feed: sign-ins, sign-outs and changes to the parent organization's security settings. Parent organizations received the change gradually, and parent-organization keys saw no difference. Before concluding that activities are absent, page until `has_more` is `false`, because a page can be shorter than `limit`.

**Platform and model support.** Async tools, which let Claude keep working during a slow tool call, reached the Messages API on December 9, 2026 for the platforms and models that support them. On the Claude API, the Models API value `capabilities.async_tools.supported` answered the question for a given model. Missing types called for the latest SDK version.

**Organization eligibility.** On December 10, 2026, the Usage and Cost Analytics API added breakdowns by claude.ai project and project tag, in beta for Claude Enterprise organizations with access to project tags. These tags classify usage and cost. Their Admin API, also in beta, could list tag keys, add values to a key's list and set tags on claude.ai projects.